**A search that finds nothing better**

After many changes to a Claude API workload have been weighed on an eval, it may turn out that no eligible configuration displaces the setup already in use. That setup is then the pick among configurations costing no more per task than today, and also the pick among everything inside the cost limit. A measured latency search reports this outcome with the finding "no changes recommended".